Interactive pages that Claude saves on people's computers are called live artifacts, and in third-party (3P) deployments of Claude Desktop they work unless an administrator switches them off. After they are switched off, pages made earlier appear as a saved picture and nothing more. Version 18.57950.1, released on 2026-12-08, introduced the switch: give `liveArtifactsEnabled` the value `false`.